**Worked example: the first two turns with cache diagnostics (Python SDK)**

Cache diagnostics reports where a Claude Messages API request diverged from an earlier one, which helps explain prompt cache misses. This example uses `claude-opus-5-6`; the feature works on every model through the Messages API, on both the Claude API and Claude Models on Google Cloud (Anthropic managed), but not in Managed Agents.

```python
client = anthropic.Anthropic()
SYSTEM = "You are an AI assistant analyzing a large document. <document>...</document>"
messages = [{"role": "user", "content": "Summarize section 1."}]

first = client.beta.messages.create(
    model="claude-opus-5-6",
    max_tokens=1024,
    cache_control={"type": "ephemeral"},
    system=SYSTEM,
    messages=messages,
    diagnostics={"previous_message_id": None},
)

messages.append({"role": "assistant", "content": first.content})
messages.append({"role": "user", "content": "Now section 2."})

second = client.beta.messages.create(
    model="claude-opus-5-6",
    max_tokens=1024,
    cache_control={"type": "ephemeral"},
    system=SYSTEM,
    messages=messages,
    diagnostics={"previous_message_id": first.id},
)
```

The opening call has no predecessor, so `first.diagnostics` is always `None` (JSON `null`). Its `cache_read_input_tokens` will normally be zero, since this turn writes the cache instead of reading it. Neither value signals a fault.

The second call names a real `id`, so its results can be interpreted. Suppose `second.diagnostics` is `None` and `cache_read_input_tokens` is large: the cache was hit and the setup works.

Suppose instead that `second.diagnostics` is `None` while `cache_read_input_tokens` is zero or close to it. The requests match, so hunting for a changed prompt would waste time. No entry existed to be read, for one of two reasons. The entry may have expired between the calls, or the prompt may be shorter than the minimum cacheable length. With a placeholder as brief as the `<document>...</document>` shown here, prompt length is the first thing to examine.